**Q: I don't get the thinking content back from Claude Opus 5.6, so I figure `max_tokens` only needs to fit the visible answer. What size do people use?**

Size it for the thinking too. On Claude Opus 5.6, thinking counts toward `max_tokens` whether or not its content is returned, so leave room. For agentic coding, use 128,000 tokens, which is the model's maximum. For other work at `xhigh` or `max` effort (the two highest levels of the effort parameter), 64,000 is the starting point. Stream the response when limits are this large. The field is spelled `maxTokens` in the Java and PHP SDKs and `MaxTokens` in C# and Go.